**Who the Team plan was introduced for**

*I've handled software purchasing for years and I like to know how a plan was positioned early on. How did Anthropic describe Claude's Team plan back in 2024, and who was it aimed at?*

Businesses were the audience. In its support article on the Consumer Terms of Service update that took effect on May 1, 2024, Anthropic described the Team plan as new and presented it to businesses looking to boost their productivity by collaborating with Claude. The mention was brief and appeared next to the news that Claude was available as an iOS app via the Apple App Store. The terms update itself concerned subscriptions to consumer services, such as Claude Pro, that were purchased via an app.